**`bash` and `text_editor` at a glance**

`bash` and `text_editor` are Anthropic-schema client tools in the Claude API, so Anthropic defines their schemas and trains Claude on them, and your application executes the calls and returns a `tool_result`.

| Tool | Purpose |
| :---- | :---- |
| Bash tool | Runs shell commands in a persistent session that maintains state |
| Text editor tool | Views and modifies text files to debug, fix, and improve code |